An applicant who follows a link from a software vendor may notice that the site calls that vendor a "platform" or a "partner." Both words mean the company whose product, for instance a customer support tool, the applicant's organization uses Claude in. The vendor's link is the way in for such a customer, and the place where it leads is the Verification Portal, which Anthropic provides for applying to its programs.